**Briefing for a managing partner: faster research with Claude, and how to judge it**

**The opportunity.** Claude, Anthropic's large language model, can work quickly through case law, statutes and legal commentary in large volumes. From that material it can identify relevant precedents, draw out key legal principles and condense complex arguments. Research moves faster, and the firm's professionals have more room for higher-level analysis and strategy development. The same summarization ability helps streamline contract review, litigation prep and regulatory work, saving time and ensuring accuracy in legal processes.

**The difficulty.** Partners will ask whether the summaries are any good, and that question has no easy number attached. Unlike many other natural language processing tasks, summarization often lacks clear-cut, objective metrics, and two readers may prize different aspects of the same text. Agreeing on criteria beforehand keeps the discussion grounded. Six are suggested:

- factual correctness
- legal precision
- conciseness
- consistency
- readability
- bias and fairness

**Two criteria applied to research.** Suppose an associate receives a summary of several opinions on a contested question. Under legal precision, she checks that the terms are right and that the references to statutes, case law or regulations are correct and in line with legal standards. A misattributed holding would fail this test. Under bias and fairness, she asks whether the competing arguments and positions are depicted evenhandedly. A summary that dwells on the authorities favoring the client and slights the rest would fail here, even if every sentence in it were accurate.

**Next step for the technical staff.** An example legal summarization implementation is available as the summarization recipe in the Claude Cookbook: https://platform.claude.com/cookbook/capabilities-summarization-guide.